Reading a scheduling vendor's contract, a paralegal finds that the data terms are not attached; one clause just points to a web address. She asks whether that counts as having no data terms at all.

It does not, under the vendor-agreement-review skill in Anthropic's commercial-legal plugin. A DPA, the document holding a contract's data terms, may be incorporated by reference with wording such as "available at [URL]" or "as set forth at [URL]". The skill treats such a DPA as part of the contract even though it is not in front of the reviewer. Claude is told to note it explicitly in the Orient table, the summary built in Step 1, and in the review memo, and not to proceed silently as if it were absent. In the skill's words, "A missing DPA and an unread DPA are different gaps — label them differently."